Agent view in Claude Code accepts voice dictation when dictation is in hold mode, the push-to-talk mode that records while a key is held. Focus the dispatch input or a peek-panel reply, then hold your push-to-talk key and speak. The dictated text goes to a background session. Hold mode can be enabled with `/voice hold`.